**Q: Is there a way to wipe everything Claude Code has stored about one project?**

Yes. Claude Code, Anthropic's agentic coding tool for the terminal, added the `claude project purge [path]` command in version 2.1.126. It deletes all Claude Code state for a project, which covers the project's transcripts, tasks, file history and config entry. The command supports four options: `--dry-run`, `-y/--yes`, `-i/--interactive` and `--all`. Since the command deletes state, you can start with the dry-run option:

```bash
claude project purge --dry-run
```

The `[path]` argument is optional and identifies the project whose state is purged.